An engineering lead, Olumide, wants all delegated work on Haiku. He began editing helper files one at a time, then realized new files keep appearing.

Claude Code offers a single switch that covers every subagent, teammate, and workflow agent. He sets `CLAUDE_CODE_SUBAGENT_MODEL` to the chosen model and `CLAUDE_CODE_SUBAGENT_MODEL_FORCE` to `1`. This needs Claude Code v2.1.257 or later. In the `env` block of a settings file, it looks like this:

```json
{
  "env": {
    "CLAUDE_CODE_SUBAGENT_MODEL": "haiku",
    "CLAUDE_CODE_SUBAGENT_MODEL_FORCE": "1"
  }
}
```

To confirm, Olumide runs `/tasks` while a subagent is working and reads the model on its row. Two exceptions stay on their parent conversation's model: a fork, and a skill that runs in a subagent with `model: inherit`.